# How to create an enrollment link with curl on the Claude API

To send the end customer of a user profile to the Verification Portal, call the Claude API's Create Action URL endpoint, `POST /v1/user_profiles/{user_profile_id}/action_urls`. These steps use curl against `api.anthropic.com`.

**1. Set two environment variables.** Put your API key in `ANTHROPIC_API_KEY` and the profile's ID in `USER_PROFILE_ID`.

**2. Send the request.**

```bash
curl https://api.anthropic.com/v1/user_profiles/$USER_PROFILE_ID/action_urls \
    -H 'Content-Type: application/json' \
    -H 'anthropic-version: 2026-10-21' \
    -H "Authorization: Bearer $ANTHROPIC_API_KEY" \
    -d '{
          "action": {
            "type": "enroll_end_user"
          }
        }'
```

The endpoint defines two optional headers, both strings: `anthropic-version` and `anthropic-workspace-id`. This command sends the first, set to `2026-10-21`, and omits the second.

**3. Read the response.** A successful call returns status 200 with a body like this one:

```json
{
  "expires_at": "2026-03-15T10:15:00Z",
  "type": "user_profile_action_url",
  "url": "https://platform.claude.com/user-profiles/enrollment/M3J0bGJxZ2ppMnptbnB1"
}
```

**4. Deliver the link.** Take the value of `url` and give it to the person who is to take the action, which for `enroll_end_user` is the end-user whom the profile represents. Until the time in `expires_at`, the link can be opened by anyone who holds it, so send it to that person and not to a group or a shared channel.